**New to the Zoom web SDK here. How does my code find out whether setup or joining worked?**

You pass callbacks, because the Zoom Meeting SDK Web Client View has a callback-based API. `ZoomMtg.init()` and `ZoomMtg.join()` each accept a `success` function and an `error` function. For `init`, `success` is called on successful initialization and `error` on an init failure; for `join`, they are called on a successful join and on a join failure. The join can be started from the init's `success` callback:

```javascript
ZoomMtg.init({
  leaveUrl: '/meeting-ended',
  success: () => {
    ZoomMtg.join({
      signature, meetingNumber, userName, passWord,
      success: (res) => console.log('Joined meeting'),
      error: (err) => console.error('Join failed:', err)
    });
  },
  error: (err) => console.error('Init failed:', err)
});
```